FULL and SKIP_ALL are the two outcomes of switching a platform on or off in TRES Finance. A platform in the FULL state gets collected in commits, while one in SKIP_ALL is skipped entirely. The first results from an entry such as `{ platform: ARBITRUM, enabled: true }` and the second from one such as `{ platform: POLYGON, enabled: false }`, each passed to the `setPlatformCollectionStatus` mutation of the TRES MCP GraphQL API.